**Q: One of our local sessions has `truncated: true`, and its messages stop well before the session actually ended. What happened to the rest?**

That session exceeded what the Claude Compliance API can return. The `truncated` field, false by default, is true when a local session has more than 100,000 inference calls, the most the service can return for one session.

In that case the messages endpoint returns only the session's earliest calls, up to 100,000, and ends before the session does. The `updated_at` timestamp, normally the time of the last retained call, becomes a lower bound on the latest call and can differ between the list and retrieve endpoints. Every session within the 100,000-call bound has `truncated` set to false.